The law-student plugin's cold-start-interview skill, part of Anthropic's claude-for-legal repository, says that a study tool is not the right starting point for someone navigating a real legal issue of their own. It names the jurisdiction's lawyer referral service as the fastest route: the state bar in the US; the SRA or Bar Standards Board in England & Wales; the Law Society in Scotland, Northern Ireland, Ireland, Canada or Australia; or the jurisdiction's equivalent. The skill also mentions legal aid for individuals and local law school clinics, which can point people onward.